**Q: I've written clients for plenty of APIs where an on/off setting is a plain boolean. For the Claude API's beta Compliance Settings, is `BetaComplianceSettingsStateParam` just `true` or `false`?**

It isn't a boolean. In the Claude API's beta Compliance Settings, `BetaComplianceSettingsStateParam` is one of two objects, and each carries a `type` field with a fixed string.

For the enabled state, the object is `BetaComplianceSettingsStateEnabledParam`:

```json
{ "type": "enabled" }
```

For the disabled state, the object is `BetaComplianceSettingsStateDisabledParam`:

```json
{ "type": "disabled" }
```

Those two variants are the whole definition. In your client, model the value as a union of two object types distinguished by `type`, where the strings are exactly `"enabled"` and `"disabled"`.